**Keeping credentials off the `ant` command line**

Shell history and process listings expose whatever is typed as a command-line value, so version 2.0.0 of `ant`, the CLI for the Claude API, takes no key or token that way. An API key now arrives through `ant auth login`, the `ANTHROPIC_API_KEY` variable, or `--api-key-stdin`. An authentication token arrives through `--auth-token-stdin` or `ANTHROPIC_AUTH_TOKEN`. A script that halts with `flag provided but not defined` after the upgrade may still contain `--api-key` or `--auth-token`, the removed flags that had warned of deprecation from v1.27.0 onward.

```bash
export ANTHROPIC_API_KEY="$KEY"
ant models list
```